Problems that AI has not reliably handled before, agent tasks that run for a long time, and coding are the kinds of work at which Anthropic says one Claude model class is especially capable. In its July 24, 2026 model selection article, Anthropic ranked that class as its most capable and described its capabilities as frontier-level across domains. The class is called Mythos.